Making, fetching, changing, removing, listing and searching short links from Claude each correspond to a named tool. Creation is `create_link`, retrieval is `get_link`, and edits go through `update_link`. Deletion has two tools, `delete_link` and the batch version `batchDeleteLinks`. Finding links is covered by `list_links` and `search_links`. Together these seven make up the link tools of the Linkly connector for Claude.